Budgeting for Claude in a Claude Enterprise organization now means planning for a single blend of chat and agentic work (Claude running code or working with files to produce finished output). The proportions depend on the tasks members bring. Members used to begin in either chat or Claude Cowork; now all conversations open in one place and turn agentic only when the task needs it. That shared entry point is unified Claude.